**Q: I'm new to generative UI. In Anthropic's CopilotKit finance demo, charts show up right inside the conversation. What makes that happen?**

A: The charts come from tool calls. The copilot-kit-ag-ui quickstart in anthropics/claude-quickstarts defines four visual tools: payoff timeline, growth projection, budget breakdown and scenario comparison. It passes them as `backendTools` to `@ag-ui/claude-managed-agents`, the adapter between Claude Managed Agents and the AG-UI protocol.

The adapter registers those tools on each session. When the agent calls one, the adapter streams the call to the browser as `TOOL_CALL_*` events and posts the handler's ack back to the session so the turn keeps flowing. In the browser, CopilotKit's `useRenderTool` mounts an interactive React component for the call inline in the chat.